**Q: Which Rust calls manage Managed Agents vaults, and what comes back from each?**

Vaults, the objects under which Managed Agents credentials are nested, are handled by the beta accessor `client.beta().vaults()` in the Anthropic Rust SDK. It has six methods:

- `create(VaultCreateParams)` calls `POST /v1/vaults`.
- `list(VaultListParams)` calls `GET /v1/vaults`.
- `retrieve`, `update` and `delete` call GET, POST and DELETE on `/v1/vaults/{vault_id}`.
- `archive` calls `POST /v1/vaults/{vault_id}/archive`.

When awaited, `create`, `retrieve`, `update` and `archive` return `BetaManagedAgentsVault`. Two methods differ: `list` returns `Page<BetaManagedAgentsVault>`, and `delete` returns `BetaManagedAgentsDeletedVault`.